A greeting-card generator has a few paragraphs of tone guidelines that never change. Its developer flagged them for reuse, ran a hundred identical tests, and saw successful responses with an unchanged bill.

```json
"system": [
  {"type": "text", "text": "<short tone guidelines>", "cache_control": {"type": "ephemeral"}}
]
```

The marker is valid prompt-caching syntax for the Claude API. The clue is `cache_creation_input_tokens`, the count of tokens written to the cache, which comes back as `0`. Every model has a minimum cacheable prefix length, and a shorter prefix is simply not cached. No error is raised.

The check is to compare the token count of everything up to the marker with the model's minimum. For example, the minimum is 512 tokens on Claude Opus 5, 1024 on Sonnet 4.6, 2048 on Opus 4.7 and 4096 on Haiku 4.5. A few hundred tokens of guidelines can fall under all of them.